Six digits, produced by Zoom rather than by the integrating app, are what link a customer and a support agent in a basic cobrowse setup. The code is created once the customer starts a support session and is shown on the customer's side. From there the customer passes it along, and the agent joins by typing it in. The Zoom plugin's get-started guide for the Zoom Cobrowse SDK calls this sequence the auto-generated PIN flow.